Mei-Ling ran her inventory prompt through an automated rewrite and got back a version that produces XML, but the warehouse software she feeds only reads JSON. A few answers in her tests also still miss the point.

With the prompt improver in the Anthropic Console, announced on October 14, 2024, the first generated prompt is not final. After the new prompt appears, the user can give Claude feedback on what is and isn't working, test again, and repeat the process until satisfied. The improver can also modify both the prompt and its examples based on arbitrary requests. Anthropic's own illustration is asking Claude to change the prompt and examples to have JSON-formatted outputs instead of XML-formatted outputs, which is the request Mei-Ling would make, along with notes on the answers that went wrong.